**A `-p` run in auto mode ends with an execution error**

Suppose a non-interactive Claude Code run started with `-p` in auto mode quits and reports an execution error. One possible cause is that the server repeatedly supplied no safety verdict for Claude's responses. With the default text output, check stderr, because that is where the explanation prints. An interactive session handles the same condition differently: a warning shows up in the transcript and the turn ends. In both cases the text starts with `Auto mode is unavailable — the server returned no safety verdict`.